By the fourth message of a conversation, Claude Fable 5.1 can be reading three earlier thinking blocks although Claude Opus 5.5 handled message three. During that middle request, Opus 5.5 left the two Fable 5.1 blocks unread without any error and wrote a block of its own. Since the application kept sending a single full history to the Claude API, Fable 5.1 afterward reads its two blocks plus the Opus 5.5 one. Preserved thinking is the feature deciding each of these reads.